**Can I use `/commercial-legal:customize` as a shortcut to build my profile from scratch?**

No, it only adjusts a profile that already exists. This skill in Anthropic's claude-for-legal repository tells Claude to begin by reading the plugin config and the shared company profile one level up:

```
~/.claude/plugins/config/claude-for-legal/commercial-legal/CLAUDE.md
~/.claude/plugins/config/claude-for-legal/company-profile.md
```

If the plugin config is missing, or still holds `[PLACEHOLDER]` values, Claude is instructed to send you to setup with this message: "You haven't run setup yet. Run `/commercial-legal:cold-start-interview` first — customize is for adjusting a profile you already have." The cold-start interview is the first-run conversation that writes the practice profile.